**Line-by-line commentary: a Python request with a turn-scoped reminder**

The listing uses the Anthropic Python SDK to ask Claude Opus 5.6 for a status update while imposing a length limit on this reply only.

```python
client = anthropic.Anthropic()

response = client.beta.messages.create(
    model="claude-opus-5-6",
    max_tokens=4096,
    messages=[
        {"role": "user", "content": "Draft a short status update on the database migration for the team channel."},
        {"role": "system", "clear_at": "next_user_message", "content": "The reader is on call: keep this reply under 50 words."},
    ],
    betas=["mid-conversation-system-clear-at-2026-08-21"],
)

for block in response.content:
    if block.type == "text":
        print(block.text)
```

`client.beta.messages.create` is the entry point here because turn-scoped system messages are in beta.

`model="claude-opus-5-6"` names a supported model. The beta covers whatever other mid-conversation system messages cover. On the platform side that is the Claude API, Amazon Bedrock (on bedrock-runtime through InvokeModel only, not Converse), Claude Platform on AWS, Claude Models on Google Cloud (Anthropic managed or Google managed) and Microsoft Foundry.

The second entry in `messages` has `"role": "system"`, so the word limit is applied as a system instruction and not as ordinary user text.

`"clear_at": "next_user_message"` is what limits its life. The model receives the text only while no `role: "user"` message comes after it. Dropping the field would select the default, `"never"`, and the 50-word limit would then be delivered at that position on every request that includes the message. The turn-scoped value is the fit when an instruction concerns one turn: it is read once for that turn and afterward rests in the history at no token cost.

`betas=[...]` supplies the required header, `mid-conversation-system-clear-at-2026-08-21`.

The closing loop prints only the blocks of `response.content` whose `type` is `"text"`.